# Questions and answers: everyday changes in Claude Desktop, November 19 and 20, 2026

**My plugin theme has sound. Why is the session silent?**
Plugin themes in the Code tab gained message styles and sound in Claude Desktop v6.28899.6 (2026-11-20). Nothing played until the speaker in the session's title bar was pressed.

**I typed while the page was loading and the text vanished. What happened?**
One cause, starting with v6.28899.2 (2026-11-19), was switching organization in another window. That action cleared text typed during loading. If a first message was waiting to send, it wasn't sent, and a notice reported that.

**Do I need to restart the app when Claude Code fails to download?**
Version 6.28899.2 removed the wait for a restart. After a failed download of Claude Code, the app made another attempt on its own within minutes.

**I locked my screen while using Record a skill in Cowork. Is it still recording?**
As of v6.28899.2, locking the screen ended the recording. So did the computer going to sleep and, on a Mac only, switching users.

**Is the recording lost at that point?**
It wasn't lost straight away. The recording stayed until you picked Done or Discard, but it was discarded after an hour.

**Which of these applied where?**
The theme change was listed for Code and the recording change for Cowork. The cleared text and the download retry were general changes to the app.